Calling `make_confirm()` (`makeConfirm()` in TypeScript) produces a `confirm` approval callable that starts with nothing approved. This factory comes from Anthropic's example for the browser toolset, in beta in the Python and TypeScript SDKs, and it creates the `granted` set anew on each invocation:

```python
def make_confirm() -> Callable[[BetaConfirmContext], bool]:
    granted: set[tuple[str, str, str]] = set()

    def confirm(context: BetaConfirmContext) -> bool:
        ...

    return confirm
```

Invoke it once for every toolset you construct, and build a separate toolset for every user.